`limit` on `GET /v1/organizations/plugins/{plugin_id}/versions` accepts values from 1 to 1,000. This Claude Enterprise Plugins API endpoint needs the `read:plugins` scope and sorts versions by `created_at` descending, which puts the version named by the plugin's `latest_version_id` first. The Anthropic Python SDK requests additional pages by itself during iteration:

```python
import anthropic

client = anthropic.Anthropic()

for version in client.organization.plugins.versions.list(
    "plugin_01Hq3vX8kZcN2mB7pR4tY9wL", limit=50
):
    print(f"{version.id}: {version.manifest_version}")
```